Claude Code sessions routed through Microsoft Foundry must be kept free of protected health information (PHI). The reason is the scope of HIPAA readiness, the arrangement Anthropic provides for organizations that handle PHI. Claude in Microsoft Foundry is an eligible service for HIPAA readiness when its requirements are met, but the arrangement doesn't extend to Claude Code on Foundry.